`ip-renewal-watcher` is an agent in the ip-legal plugin of Anthropic's claude-for-legal repository. It runs the plugin's portfolio skill on a schedule, weekly by default, and posts the Mode 2 report, which is the skill's deadline report, to the channel named in CLAUDE.md → Renewal alerts. If 🔴 items appear, meaning grace or lapsed items, the agent posts them immediately regardless of schedule.